**Q: I draft a lot with Claude and then copy everything into Google Docs by hand. It's tedious! Can the desktop app just make the Google file for me?**

It can, provided Google Drive is connected. Claude Desktop v2.16120.0 (2026-09-29) added creating a Google Doc, a Google Sheet or a Google Slides deck from the Output picker in a new chat. Connect Google Drive first, start a new chat, and choose the kind of file you want in the Output picker. A meeting summary might go to a Doc, a table to a Sheet, and a pitch to Slides. That release also fixed the Google pane showing "Owner unknown".